A startup's technical lead asks whether one model should do all the work in her product, or whether different steps deserve different ones. Kepler, which builds the Kepler Finance research platform, chose to split the work. As Anthropic's April 30, 2026 article describes, the team decomposed its workflows into a multi-stage pipeline and matched Claude models to stages. Opus 4.7 took the complex reasoning: decomposing intent, resolving ambiguity and producing structured execution plans. Sonnet 4.6 took the higher-throughput stages, where tasks are more constrained. The Kepler team's stated reason is that running everything on one model leaves either quality or cost on the table.